Getting from a customer's request for quote (RFQ) to a price takes four steps and four gates: `customer-inquiry-intake`, `data-consolidate`, a design step in Autodesk Fusion, then `quote-build`. That is the RFQ to quote chain. Inspection to CAPA (corrective and preventive action) runs `ncr-writeup` then `root-cause-capa`, and Supplier escape to alternate source adds `supplier-quote-request` after those two. Two chains end in `daily-production-report`: the scheduled Morning plant pulse starts from `data-consolidate`, and Breakdown to next report starts from `breakdown-diagnosis`. These are the five skill chains of the Claude for Manufacturing plugin.